Ingrid coordinates volunteers for a charity whose helpers live on several continents. She wants to recommend one memory add-on for their AI assistants and needs to know whether everyone can get it wherever they live.

The Claude marketplace listing for Vertiso Memory, a portable, user-owned memory layer for AI agents, states its reach in one sentence: "Available worldwide except where prohibited by applicable law or unsupported by our service providers." The default is worldwide availability, with two exceptions. The first covers places where applicable law prohibits it. The second covers places that Vertiso Memory's service providers do not support. Ingrid can tell her volunteers that Vertiso Memory is offered worldwide, while passing along both exceptions, because a volunteer in a place covered by either one falls outside the stated availability.